Before an organization disables Anthropic Human Review, which lets approved Anthropic reviewers examine what automated safety monitoring finds, it should account for agent work in that workspace. One loss is certain: dreams stop, with no workspace exempt. A second is possible, because sessions that already exist and sessions created later can both be halted. Dreams and sessions here are features of Anthropic's Claude Managed Agents service.